The `system` parameter of `client.messages.create` in the Anthropic Python SDK carries the system prompt, which is where a role for Claude is set. It is a separate argument from `messages`, the list that holds the user's question. This request gives Claude Opus 5.6 (`claude-opus-5-6`) the role of a Python coding assistant and prints the reply found in `message.content`:

```python
client = anthropic.Anthropic()

message = client.messages.create(
    model="claude-opus-5-6",
    max_tokens=1024,
    system="You are a helpful coding assistant specializing in Python.",
    messages=[
        {"role": "user", "content": "How do I sort a list of dictionaries by key?"}
    ],
)

print(message.content)
```